Trial and error is how a developer has been tuning a theme park's guest-help agent on the Claude API: tag some text as reusable, redeploy, check the bill, move the tag. Savings come and go without a pattern.

Those tags are the `cache_control` markers of prompt caching, and improvising them is a known pitfall. Placement should follow a design with four parts:

- Respect the prefix-match invariant: what gets reused is a leading part of the request that stays byte-stable.
- Classify inputs by stability, separating fixed park policies from changing ride wait times.
- Follow a breakpoint pattern, a breakpoint being a marked point in the prompt. For agent loops, the robust shape is one explicit breakpoint on the static prefix plus top-level automatic caching for the tail.
- Check for anti-patterns, such as dynamic content above a breakpoint or switching models mid-conversation, since caches are per-model.